Nadia manages a newsletter for an online bookstore and is preparing a large holiday mailing through OneSignal. Before it goes out, she wants to check how much the store is sending, how its email is regarded, and what the provider numbers have looked like over time.

The Claude marketplace listing for the OneSignal MCP server names six tools on sending volume, email, and provider metrics:

```
check_send_volume
get_active_warm_up_schedules
get_email_domains
get_email_reputation
get_provider_metrics
get_provider_metrics_timeseries
```

Her volume question matches `check_send_volume`, and `get_active_warm_up_schedules` concerns warm-up schedules that are active. On the email side, the tools are `get_email_domains` and `get_email_reputation`. Provider metrics come in two forms, `get_provider_metrics` and `get_provider_metrics_timeseries`, and the second name fits her interest in figures over time.